No installation is asked of the people who hand tasks to Claude in Slack; mentioning Claude in a channel it belongs to is enough. The preparation happens at the organization level instead, where the Slack workspace gets paired with the company's Claude organization. That pairing is what an organization needs in order to use Claude Tag, which Anthropic offers on its first-party service for Team and Enterprise plans.